# Troubleshooting: missing users and lost access during a Claude Cowork rollout

These entries cover Claude Enterprise organizations deploying Claude Cowork, the Claude product for delegated multi-step work.

**Users weren't provisioned, and no error appeared.**
Check the seat allocation. SCIM, which provisions users from your identity provider, fails silently when it tries to provision more users than the organization has seats. Consumption-based billing is no exception: seats still gate provisioning. Make sure the allocation covers everyone you intend to provision.

**People can't log in since SSO was enforced.**
Enforcing single sign-on (SSO) early shuts out every user who isn't provisioned yet, and those users have no way back in by themselves. Find an Owner who can still sign in; that Owner can usually switch off "Require SSO for Claude". Failing that, contact Support. Enforce SSO again only when groups, mappings and role-based access control (RBAC) roles are fully configured and tested.

**A user lost features right after migration to custom roles.**
The user was probably migrated without a role. Such a user loses every feature that custom roles control. Access returns when the user gets a role, or when an admin switches the user back to their previous role. To prevent a repeat, migrate only after roles are configured and every person being migrated sits in a group that has one.

**A connector, such as Slack, doesn't work for one user.**
Connectors link Claude Cowork to work tools, and each passes three gates. Check them in turn:

1. An admin has enabled the connector org-wide.
2. The user's role includes the connector.
3. The user has linked their own account.

The third gate does not apply if the organization has set up managed authorization through its identity provider.